`anthropic.compaction` spans were affected by a Claude API tracing change on December 16, 2026, when tracing started covering compactions in Claude Managed Agents sessions. With that change, a compaction's model and token usage were placed on the spans for the compaction's model requests. Any query that read the model or the token usage from the compaction span needed to be updated to read from those model request spans.